A developer at a logistics company wants one small Zoom app that does two jobs: answer commands that dispatchers type to a chatbot, and look up information in Zoom Team Chat, such as which channels a person is in.

The Zoom plugin, in the partner-built folder of Anthropic's knowledge-work-plugins repository, has an example for this case. Its rivet-sdk skill includes the Multi-Client Pattern (Two Modules, Two Ports), meant for combining chatbot command handling with Team Chat API lookups in one Zoom Rivet app.

The name describes the layout. The app loads two modules, `@zoom/rivet/chatbot` and `@zoom/rivet/teamchat`, and builds a `ChatbotClient` and a `TeamChatClient` from them. Each client gets a port of its own. The chatbot client handles slash commands, and those handlers can call the Team Chat client when they need API data.